**Can my artifact pull live data from the MCP server in my .mcp.json?**

*I have a local server set up in Claude Code. I want the published dashboard to query it on load.*

The published page can't call it. Local MCP servers configured in Claude Code, including those in `.mcp.json`, can feed Claude data while it builds the artifact, but live calls need a connector from your claude.ai account. Name that connector and the data you want in the prompt:

```text
Build a dashboard artifact of our open pull requests that pulls the live list through my GitHub connector when the page loads.
```

Connector-backed artifacts require Claude Code v2.1.209 or later and a Pro, Max, Ultra, Team, or Enterprise plan.